Discovery extraction is the step of the proposal-builder skill, in Anthropic's Small Business plugin, that turns an owner's raw material about a job into a fixed summary. The step always yields these nine lines, regardless of what came in:

```
Customer:      <who, and who signs>
Wants:         <the job, in their words>
Scope, clear:  <what is definitely in>
Scope, fuzzy:  <what is implied but not stated>
Constraints:   <access, timing, code, site conditions>
Out of scope:  <anything explicitly excluded>
Dates:         <deadlines, start windows>
Budget signal: <anything said about money>
Gaps:          <what is missing and would change the price>
```